**How do I load test a Claude apps gateway deployment without the traffic going upstream? And can it point at Bedrock's Mantle endpoint?**

Claude Code 2.1.283 covers both. For load testing, it added an opt-in `load_test_mode` block to the Claude apps gateway config. In that mode the gateway still builds and signs each request, but it does not send it upstream, and clients receive a canned reply, which lets you put load on the deployment itself. For Bedrock, the same release added an upstream provider called `mantle`, which connects the Claude apps gateway to Amazon Bedrock's Mantle endpoint.